A lab manager dislikes report templates that force her to fill an empty "Risks" heading with a sentence saying nothing. She asks what a generated status page for her instrument upgrade would contain, and whether it would carry hollow sections.

With the Project Artifact plugin, the page includes three parts: an overview with success criteria, a workstream sequence view, and a persistent "next steps" strip. Four more tabs are optional: background, plan, risks and open questions, and decisions/FAQ. Each optional tab appears only when it has substantive content. If her upgrade has a detailed plan but no recorded decisions yet, the page can show a plan tab and leave the decisions/FAQ tab out.